# Decision guide: which ID form does a pre-4.6 Claude model take on each platform?

Claude models released before the Claude 4.6 generation have a snapshot date, and platforms differ in how they write it or whether they show it at all. Start from the platform you deploy on. The examples use Claude Haiku 4.5.

**If you call the Claude API,** append the date after a hyphen, following `claude-{name}-{major}-{minor}-{YYYYMMDD}`. The result is `claude-haiku-4-5-20251001`.

**If you use Claude Models on Google Cloud (Anthropic managed),** keep that same hyphenated form, because this offering matches the Claude API format.

**If you use Claude Models on Google Cloud (Google managed),** separate the date with `@` in place of the hyphen. The pattern is `claude-{name}-{major}-{minor}@{YYYYMMDD}`, which gives `claude-haiku-4-5@20251001`.

**If you use Amazon Bedrock through `bedrock-runtime`,** wrap the dated name in an `anthropic.` beginning and a `-v1:0` ending. The pattern `anthropic.claude-{name}-{major}-{minor}-{YYYYMMDD}-v1:0` yields `anthropic.claude-haiku-4-5-20251001-v1:0`. To call the model, also add an inference profile prefix such as `global.` or `us.` to the front of that ID.

**If you use Amazon Bedrock through `bedrock-mantle`, Claude Platform on AWS or Microsoft Foundry,** expect an ID with no date. These three list the earlier models that way, and each has its own model table showing the ID to use.

Two names in this list need a second question. For Google Cloud, ask who manages the offering. For Amazon Bedrock, ask which endpoint you call.